**I'm getting a 400 after switching my Claude API calls to `claude-sonnet-5-6`. Where should I look first?**

Start with the settings in your request. Claude Sonnet 5.6 can answer with a 400 error because of certain request settings, and three examples are forced tool use, prefill, and sampling parameters. Those three are named as examples, so the full set may include more. The "Request requirements" part of the Sonnet 5.6 migration guide covers them: https://platform.claude.com/docs/en/models/sonnet-5-6/migration-guide#request-requirements

You can also ask Claude to audit the project without changing any files:

```text
/claude-api list what breaks moving to claude-sonnet-5-6. Don’t edit code.
```

Compare each setting your code sends against the requirements before you roll out the new model ID.